**I assumed any user who adds my connector by URL can approve the iframe origins and see my embedded website. True?**

No. For custom connectors, which users add to Claude by URL, embedded sites in MCP Apps are available only to a limited set of organizations, and not in every conversation. Where the feature isn't available, you can expect three things:

* Claude blocks the origins, whatever the user allows.
* Claude usually doesn't ask the user to allow the origins.
* The view, meaning the rendered instance of your app's UI, opens without the site.

User approval makes a site load only where the feature is available. Keep a fallback in the view so those other conversations still show something useful.